**Can the S&P Global plugin for Claude give me a quick roundup of deals in one sector? What would I type?**

It can. The plugin's Claude Marketplace listing calls this an industry deal flow digest and gives the example prompt "What deals closed in AI/ML this month?" According to the listing, that question produces a single-slide .pptx file, meaning one PowerPoint slide, which summarizes recent funding round activity across the sector and includes key takeaways. The information on the slide is sourced from S&P Capital IQ. The example names both a sector, AI/ML, and a time window, this month.